Create first, archive second: Terraform follows that sequence when it force-replaces an Anthropic service account configured with `create_before_destroy`. At the moment of creation the original has not been archived, and two unarchived service accounts aren't allowed identical names, so the step fails. The remedy in the Anthropic Terraform provider is to change the `name` argument of the `anthropic_service_account` in the replacing apply, so that the incoming account is called something else.